**Can our developers log in to our LLM gateway from Claude Code with their normal work accounts instead of us handing out gateway keys?**

Yes. Claude Code has a setting called `inferenceIdpOidc` that makes developers sign in to your organization's LLM gateway using their company accounts. Its value is an object holding details of your identity provider, such as the client ID. You need Claude Code v2.1.347 or later for it to work. The key is unset out of the box, and in that state developers authenticate to the gateway with a gateway credential. It is a managed setting, so an administrator deploys it on each machine, for example in `managed-settings.json`.